The `video-sdk/linux` skill of the Zoom plugin, a partner-built plugin in Anthropic's knowledge-work-plugins repository, links three GitHub sample repositories for the Zoom Video SDK on Linux. `zoom/videosdk-linux-raw-recording-sample` demonstrates raw audio and video capture. `tanchunsiong/videosdk-linux-qt-quickstart` covers UI integration with Qt6. `tanchunsiong/videosdk-linux-gtk-quickstart` covers UI integration with GTK3.